During a lunchtime demo, a sales engineer asks the chat for a week around a national park. The agent starts, an error appears in the side rail, and the turn finishes with no answer at all.

He is showing the road trip planner quickstart from anthropics/claude-quickstarts, which runs on a Claude Managed Agents session and displays the session's events in a rail. The event he sees is a `session.error` of `model_overloaded_error`. When that error is followed by a turn that ends with no reply, the quickstart's explanation is that the API was overloaded and the session's retries ran out.

The quickstart gives him two options. He can send the message again, or he can use the app's model picker to choose another model for the next trip.